**My Python script for chatting with Claude is turning into a mess of repeated dictionaries and API calls. Is there a tidy pattern people use for this?**

The Claude Academy course "Building with the Claude API" suggests three Python helper functions that make conversation management easier:

- `add_user_message(messages, text)` appends the user's text to your history list.
- `add_assistant_message(messages, text)` appends Claude's reply to the same list.
- `chat(messages)` sends the list to Claude and returns the text of the reply.

You write these functions yourself. They are useful because the Anthropic API stores no conversation history, so your code must maintain the message list and send all of it with every request. With the three helpers, each turn comes down to adding a message, calling `chat`, and recording the answer.